Legacy Zero Data Retention (Legacy ZDR) runs without automated safety monitoring and retains no Sealed Safety Data, the encrypted prompts, responses, and model reasoning. Its limit is reach: model and capability access is restricted. Enterprise Frontier Safeguards (EFS), in beta for eligible organizations, is also ZDR but differs on all three points. It opens Claude's most capable models, Anthropic runs automated safety monitoring, and Sealed Safety Data is stored in the customer's own bucket.